**Sorbet in the app, RBS in our gem: how do I type Claude messages in each?**

*Both currently say `Anthropic::MessageParam`. We're going to Ruby SDK v2.*

That name needs replacing in both, since in v2 (API version `2026-10-21`) it is a union of three role classes. Sorbet no longer accepts an instance for the type `Anthropic::MessageParam`, and in RBS a value of that type has no `role` or `content`.

| Checker | Standard | Beta |
| --- | --- | --- |
| Sorbet | `Anthropic::MessageParam::Variants` | `BetaMessageParam::Variants` |
| RBS | `Anthropic::Models::message_param` | `Anthropic::Models::Beta::beta_message_param` |

`MessageParam::OrHash` is gone for Sorbet, and each of the three role classes has its own `OrHash`. The RBS alias `message_param` formerly described the hash form and now means the union.